Anthropic's financial services guide to building autonomous AI agents names four services and solutions that support agentic development on AWS in addition to Claude and Amazon Bedrock. They are Anthropic's Financial Analysis Solution (FAS), the Model Context Protocol (MCP), the Strands Agents SDK and Amazon Bedrock AgentCore. The list appears in chapter 03 of the guide, titled "Better together: How Anthropic and AWS power autonomous AI agents".